**Q: I set `accept` and `maxSize`, so Claude filters out wrong files and my MCP server can skip those checks, right?**

No, your server still has to check the size and type itself. In the experimental `io.modelcontextprotocol/files` extension, `x-mcp-file` marks a tool argument that takes a user's file, and its two settings differ in strength. Claude can refuse a file over `maxSize` before it calls your tool, while `accept` is only a hint.

State the same limits in `description` too, as this part of a file object does:

```json
"description": "A PDF of up to 50 MiB.",
"x-mcp-file": { "accept": ["application/pdf"], "maxSize": 52428800 }
```

When Claude's first call arrives with the file's details, check the type and size before you agree to take the upload.